The bar-prep-questions skill in Anthropic's claude-for-legal law-student plugin closes each MBE (Multistate Bar Examination) answer explanation with this citation check:

```markdown
**Citation check.** Rules and any cases cited in the explanation were generated by an AI model and have not been verified. Before you commit a rule to memory for the bar, cross-check it against your prep course outline or a jurisdiction-specific source. AI-generated rule statements are sometimes wrong on elements or confused across jurisdictions.
```

The warning covers both the rules and any cases that the explanation cites, and it asks the student to do the check before memorizing the rule for the exam.